**Q: My MCP server needs to run on the user's own computer, but my users don't have Node or Python installed. Is there a way around making them set that up?**

The `build-mcpb` skill in Anthropic's `mcp-server-dev` plugin addresses exactly this. It takes a local stdio MCP server and packages it together with its runtime, producing an MCPB bundle. Because the runtime travels with the server, users can install it without having Node or Python. The skill is meant for servers that must touch the local machine, so it fits when local access is a real requirement of your server. It is one of the plugin's three skills, alongside `build-mcp-server` and `build-mcp-app`.